An adjunct supervising attorney in a family law clinic already uses the legal-clinic plugin from Anthropic's anthropics/claude-for-legal repository to bring new students up to speed each term. He notices that the newcomers can only learn what the previous group bothered to write down, and he asks whether something handles the students who are leaving.

The plugin has a paired skill for that. His onboarding tool, `/ramp`, covers half of the turnover problem by onboarding the new cohort. `/semester-handoff` is described as "the mirror of /ramp" and covers the other half: it offboards the departing cohort. It does so by producing handoff memos that capture what the next student needs to know about every active case. He would run `/semester-handoff` as the term closes, and `/ramp` would serve the group that arrives next.